A freelance developer wants to track her coding assistant's usage across client projects, but her dashboards stay blank. She would like to see with her own eyes, in the terminal, whether the tool produces any numbers at all.

The troubleshooting guide in Anthropic's anthropics/claude-code-monitoring-guide repository recommends this for Claude Code: test with console output first. It is the second step for metrics missing from Prometheus or Grafana, after confirming that telemetry is enabled with `export CLAUDE_CODE_ENABLE_TELEMETRY=1`. She sets the metrics exporter to `console`, sets the export interval to `1000`, and runs a short prompt:

```bash
export OTEL_METRICS_EXPORTER=console
export OTEL_METRIC_EXPORT_INTERVAL=1000
claude -p "test"
```

According to the guide, metric output should then appear in the console. For sending metrics to a collector, the guide expects `OTEL_METRICS_EXPORTER` to be `otlp` rather than `console`.